**Q: I saw something called Research Report Writer on claude.com. What is it, and what would I get out of it?**

Research Report Writer is a plugin listed in the Claude marketplace on claude.com. According to its listing, you ask a question and get a short report back, and each figure in that report has its source shown beside it. The listing puts it in one sentence: "Ask a question and get a short report with the source beside each figure." So the input is a question and the output is a brief document in which a number and the place it came from appear together. The listing page has an "Add to Claude" button, which opens in a new tab.